**So I've got this huge idea that touches half our product. If I hand it to the write-spec skill, will it write one giant spec covering everything I mention?**

It isn't meant to. The write-spec skill in Anthropic's product-management plugin tells Claude to be opinionated about scope, on the reasoning that "It is better to have a tight, well-defined spec than an expansive vague one."

When the user's idea is too big for one spec, the skill's instruction is to suggest breaking it into phases and then spec the first phase. For an idea as broad as yours, the skill calls for a proposal to phase the work, with the detailed spec written for phase one.